Does a webhook endpoint for Claude Managed Agents have to answer with exactly 200? It does not. When Anthropic POSTs a state-change notification to the registered HTTPS URL, the endpoint confirms receipt by responding with any status in the 2xx range. A handler that returns 204 for an event it just processed, or for a retried event it has already seen, has acknowledged that delivery.